While sorting exit slips after school, a fourth-grade teacher lays her answer guide beside a student's paper and wonders whether the wording could differ between them. The `k12-check-for-understanding` skill in Anthropic's `anthropics/k12-teacher-skills` repository tells Claude to keep each student prompt identical to the one in the teacher file. The teacher file repeats the student file's item-number, prompt, figure and choices markup verbatim, and its template marks the spot with this comment:

```html
<!-- the same item-number / item-prompt / figure / choices markup as the student file, verbatim -->
```

The item text is written once and reused, which the skill says is what makes the handout safe to hand over unredacted. One more rule governs the prompt itself: where the answer turns on a property that only the figure shows, the prompt names that property too.